Claude Docs does not work for Claude Enterprise organizations that have Zero Data Retention (ZDR) for Claude Code, even though most other artifact types do. Anthropic's Claude changelog notes a second limit for these organizations: artifacts are not available inside Claude Code itself. The artifact support it announced for them applies to chat and to Claude Cowork on desktop.